Priya has been hired to connect a client's internal software to Remote, and she is stuck before the first call. She has no credentials yet and doesn't know which of two ways of signing in fits her case.

Her question belongs to `remote-api-auth`, one of the skills in the Remote.com plugin for Claude. It covers authenticating to the Remote.com REST API and obtaining access tokens for an integration. It is meant for setting up API access and for choosing between the two kinds of authentication: customer auth, which uses an API token, and partner auth, which uses OAuth. With the plugin added from the Claude marketplace, Priya can work through that choice and the token setup in Claude Code.